**Q: I made my own plugin and happened to give it the same name as one that our IT team ships. In Cowork I only ever see their version. Shouldn't both show up?**

No, only theirs loads if it's in the system `org-plugins` directory. Claude Desktop v7.37095.0 (2026-11-24) changed Cowork and Chat in third-party (3P) deployments for this case. When a plugin in the system `org-plugins` directory and a person's own plugin have the same name, the app loads only the plugin in the `org-plugins` directory.

For example, if IT placed a plugin named `sales-tools` in `org-plugins` and yours is also named `sales-tools`, Cowork and Chat load the IT copy and skip yours. The rule is triggered by the matching name.